Context editing is a beta feature of the Claude API that clears stale tool results and thinking blocks out of the transcript while a long-running agent piles up turns. It suits the case in which earlier tool outputs have stopped being relevant. The transcript stays lean, and the structure of the conversation is kept.